`federation_issuer_id` is the single path parameter of the Claude API's beta Archive Federation Issuer endpoint. It is a string that holds the ID of the federation issuer to archive, where a federation issuer is an external OIDC identity provider registered for workload identity federation. An issuer ID looks like `fdis_01SDCCSbTxrXDpWc1phhtcfK`, and it fills the placeholder in this route:

```
POST /v1/organizations/federation_issuers/{federation_issuer_id}/archive
```